`aws-external-anthropic:GetSession` grants read access to what lies beneath a Claude Managed Agents session on Claude Platform on AWS. Eight sub-resource routes share this one AWS IAM action:

```text
GET /v1/sessions/{id}/events
GET /v1/sessions/{id}/events/stream
GET /v1/sessions/{id}/resources
GET /v1/sessions/{id}/resources/{id}
GET /v1/sessions/{id}/threads
GET /v1/sessions/{id}/threads/{id}
GET /v1/sessions/{id}/threads/{id}/events
GET /v1/sessions/{id}/threads/{id}/stream
```

Events, resources and threads have no read actions of their own, and the two streaming routes are authorized exactly like the others. AWS CloudTrail records each of these calls as a Data event.